Sailing club race instructions are edited all season as a Claude Docs document, and the webmaster wants the latest wording in Word format for the notice board printer.

The Compliance API for Claude Enterprise lists such documents through List code artifacts, with `artifact_type` set to `claude_docs`. Their `versions` list is empty and `published_version_id` is `null`, so the download uses the artifact's ID:

```
GET /v1/compliance/apps/code/artifacts/{artifact_id}/content?multi_file_format=zip
```

The response is a ZIP archive of the current text, holding one Word (.docx) file for each tab that contains text. Comments from the race committee, uploaded files such as course charts, and edit history are left out, so those need another route to the notice board. Downloading Claude Docs through the Compliance API is in beta. The request uses a Compliance Access Key with the `read:compliance_user_data` scope.